**Turning off GitHub files in Claude Desktop projects**

An admin who wants to stop users from adding GitHub repository files to projects can do it through the per-tool policy of the local GitHub connector, at the cost of Claude no longer reading files in repositories. The feature being disabled exists in Claude Desktop 20.12914.0 or later on third-party inference. The change goes in the `managedMcpServers` entry whose `server` is `github`: inside its `toolPolicy`, the value `"blocked"` is given to the tool `get_file_contents`.